An operations lead has run the 7 a.m. meeting from the same report for months. Now that it has moved to a dashboard, he asks whether he must relearn where everything is.

He doesn't. In Anthropic's Claude for Manufacturing plugin, the Today panel of the morning-plant-pulse skill's Operations Command Center keeps the order of the morning report in the daily-production-report skill, and the dashboard is where that report now lives. From top to bottom:

1. Safety lines, then safety-flagged diagnosis records
2. "Blocked — safety status unknown" records
3. Freshness banner
4. Today's actions
5. Output against plan
6. OEE
7. Downtime
8. Priced losses
9. Exceptions
10. Data problems
11. "Checked, nothing wrong"

Safety-flagged records and blocked records appear only when there are any.